**Locating MCP server logs for a Claude Desktop session over SSH**

To read Claude Code's MCP server logs from a Claude Desktop SSH remote session, look on the host, where the Claude Code engine runs, and pick the path that matches the host's operating system. A Windows host keeps them in `%LOCALAPPDATA%\claude-cli-nodejs\Cache\`. On a macOS host, the logs are in `~/Library/Caches/claude-cli-nodejs/`. For Linux hosts, the folder to open is `~/.cache/claude-cli-nodejs/`.